**Seconds versus minutes when deploying the research analyst**

Synchronous function limits on serverless platforms are often measured in seconds, whereas a research turn in Anthropic's Chat SDK × Managed Agents quickstart runs for minutes. The quickstart gives two ways to handle the mismatch: verify beforehand that the platform allows long streaming responses, or shift the turn into a queue. The cap applies because one response is kept open from the start of the turn to its end, on the `/api/chat` route.